An owner who defined a report last month should not be interviewed about it all over again. Anthropic's small-business plugin describes that kind of repeat questioning as "the fastest way to make this skill feel broken," referring to its report-builder skill. To avoid it, Claude is told to look at the owner's previously built report definitions first and hold any questions until it has done so. Those definitions are kept in the skill's reference file, `saved_reports.md`.